**My agent reads far more than it writes, so input must be my biggest cost on Claude Managed Agents, right?**

Not necessarily, because output tokens are priced higher. Anthropic's example is a 1-hour coding session on Claude Opus 5.6, which costs $4 / MTok for input and $20 / MTok for output:

| Item | Amount | Cost |
| --- | --- | --- |
| Input | 50,000 tokens | $0.20 |
| Output | 15,000 tokens | $0.30 |
| Runtime | 1.0 hour at $0.08 | $0.08 |
| Total | | $0.58 USD |

The session reads more than three times as many tokens as it writes, yet output is the largest line. Runtime comes last. On Claude Opus 5.6 each output token costs five times what an input token does, so uncached input leads only when it exceeds five times the output.